A connection to api.pagespool.com is part of one Claude marketplace plugin for producing short sourced reports. The connector that makes this connection is Pagespool for MarkItDown, and it is packaged alongside a second component called research-report. These two items are what the listing on claude.com names as included in the Research Report Writer plugin.